**Writing a default branch for unsupported thread requests**

Error handling for message threads (beta header `message-threads-2026-08-12`) needs a fallback path, since the Claude API can introduce new reasons for a `thread_unsupported_request` error. An unknown reason is handled by resending the whole conversation with no `thread` parameter. The known reasons are over 4 cache breakpoints (`cache_control`), unsupported compaction or context management (`context_management`), setting `fallbacks` in an organization that can't use it with threads (`fallbacks`), HIPAA readiness (`hipaa`), and Inference hooks (`inference_hooks`). The reason is read from `error.details.unsupported` when that field is present.